Before her team connects Claude to the service where their sites are deployed, an operations lead at a design agency is asked to write a short onboarding note. She needs to state exactly which tools the integration brings, by name.

The team deploys on Vercel, so the relevant entry is the Vercel connector in the Claude marketplace, which is Vercel MCP, Vercel's official MCP server. Its listing names seven tools:

```
search_vercel_documentation
list_projects
get_project
list_deployments
get_deployment
get_deployment_events
list_teams
```

For her note, she sorts the seven by the subject in each name. Documentation has one, `search_vercel_documentation`. Projects have two, `list_projects` and `get_project`. Deployments have three, `list_deployments`, `get_deployment` and `get_deployment_events`. Teams have one, `list_teams`. She adds that the connector is installed with the "Add to Claude" button on its marketplace page.